At the bottom of the Claude lineup, the smallest model trades accuracy for price. In Anthropic's runs on knowledge questions, it cost a fraction as much per question as the model one tier below Claude Fable 5.1, and its accuracy was markedly lower. That profile suits high-volume work in which the outputs can be checked. It does not suit long agentic loops, where a model works through a task over many turns.